A small-town lawyer represented a landlord suing for unpaid rent in spring and a shop owner being sued in summer. He doubts that any single setting could fit both files. The litigation-legal plugin, in the GitHub repository anthropics/claude-for-legal, covers users like him who represent both sides or whose side varies.

Its `/cold-start-interview` skill captures the default during setup. After that, five skills ask about the side per matter when it changes the output: `demand-draft`, `subpoena-triage`, `matter-intake`, `chronology` and `claim-chart`. The side matters because plaintiff framing treats demand letters as assertions and discovery as offensive, while defense framing treats letters as received and discovery as defensive. On the landlord's file he would answer plaintiff, and on the shop owner's file he would answer defense.